**Where did the governance rules for MCP working groups get published?**

SEP-2149, the Model Context Protocol (MCP) group governance proposal created 2025-01-15, lists the location in its reference implementation. The governance rules, which form Part 1 of the SEP, were placed in this file:

```
docs/community/working-interest-groups.mdx
```

That file is published as the Working and Interest Groups page on modelcontextprotocol.io. The rules cover what stays consistent across all Working Groups and Interest Groups, such as decision-making, membership tiers and escalation. The page also links to the copyable charter template, Part 2 of the SEP, which each group fills in with its own scope and leadership. SEP-2149 is Final, so this path reflects the design as accepted.